`perf_fields` belongs to `_state.json` in an eval built with `/claude-api build-eval`, the command that sets up an eval for a Claude-powered app. It holds the side-channel metrics that the user picked. Those are per-case measurements other than output quality, chosen from options such as tool-call count, format adherence, refusals and cost. Metrics that the user passed over do not become part of it.